A second-hand marketplace tags new listings with a fast call that sets thinking to `"disabled"`. After a teammate merged a shared helper that adds `block_binding` to every Messages API request, tagging started returning 400s. The on-call developer pointed the job at a different Claude model and got the same status.

Changing models cannot help here. `block_binding` is the beta object, sent under `anthropic-beta: thinking-binding-controls-2026-08-01`, that sets how the preserved-thinking check treats replayed `thinking` blocks whose earlier conversation changed. With thinking `"disabled"`, sending it is a 400 on every model, header or no header.

The repair is to have the helper omit `block_binding` whenever thinking is disabled. Calls where the check matters, on models that run it such as Claude Fable 5.1, pair the object with adaptive thinking:

```json
"thinking": {"type": "adaptive", "block_binding": {"prefix_mismatch_behavior": "drop_block"}}
```